**Why archived tunnels are missing from a list**

An archived tunnel does not show up in a plain `GET /v1/tunnels` call to the Claude API, because List Tunnels leaves archived tunnels out by default. To see them along with the others, set the boolean query parameter `include_archived` to true; when omitted, its value is false.

```
GET /v1/tunnels?include_archived=true
```

This endpoint belongs to the research-preview Tunnels API, which needs `anthropic-beta: mcp-tunnels-2026-06-22` and can change with no deprecation period.